One module in the `commerce_common` package of anthropics/commerce-agents is listed as serving earlier models only. It deals with grounding, and it is where a developer working on the repository's shopping agent or merchant agent finds the rule type `GroundingRule`, the matchers that come with it, and `first_forced_tool`. The file is `grounding.py`.